# Annotated Python: choosing the next step after a failed transcript read

This function takes the HTTP status and parsed JSON body of a failed session read from the Claude Compliance API. Local sessions run on users' machines and remote sessions run in the cloud. The caller fills in `listed` and `listed_status` from `GET /v1/compliance/apps/sessions/local` or `GET /v1/compliance/apps/sessions/remote`. The returned strings are the application's own labels.

```python
def next_step(http_status, body, listed, listed_status=None):
    error = body["error"]
    if http_status == 400:
        return "inspect_request"
    if http_status != 404 or error["type"] != "not_found_error":
        return "other_error"
    message = error["message"]
    if message == "Local session not found." and not listed:
        return "drop"
    if message == "Remote session not found.":
        if not listed:
            return "drop"
        if listed_status == "pending":
            return "retry_after_pending"
    return "keep_and_review"
```

**The 400 branch.** A malformed session ID yields 400 Bad Request and not 404. Local IDs must be well-formed `clls_` identifiers and remote IDs must be well-formed `cse_` identifiers, so the ID is one of the things to inspect.

**The message comparison.** `Local session not found.` shares its status and type with `Local sessions are not available.`, so the text must be read. The second message falls through to `keep_and_review`, as does any reworded message, since wording might change over time.

**The local drop.** An unlisted local session has aged past retention or is no longer in an organization the key can read. The transcript is not retrievable, and the ID leaves the queue.

**The remote branches.** An unlisted remote session has been deleted, and its transcript is not retrievable. A `pending` one is retried after it leaves that status.